Kwame has verified what his Claude Code self-hosted runners can call out to. Now his team lead at a payments startup asks the reverse: can other machines on the network reach a runner?

Setup for Claude Code's self-hosted Agent Proxy (public beta) includes an inbound check built on the runner's `/healthz` endpoint, and the order matters.

1. Kwame confirms that a running runner's `/healthz` answers on loopback. This shows that the endpoint is alive.
2. He then sends a request to it from a machine or pod that the setup's network table doesn't allow, and confirms that the request fails.

Had he skipped the first step, a failed request in the second could just mean the runner wasn't answering at all. With both results, he can report that inbound access from that machine or pod is closed.